Claude Tag, Anthropic's product for using Claude in chat tools like Slack, does more than respond when someone tags @Claude. It can also follow conversations and decide when to participate in the chat. According to Anthropic's article of August 28, 2026, it makes that decision by drawing on three things: the available context, its memory, and any standing instructions it has been given.